Tines 3B, an enterprise AI platform listed on the Claude Marketplace, divides its work between Claude and Tines. Claude powers the intelligent applications, agents and workflows. Tines provides the infrastructure and the controls that IT and Security teams need in order to support those applications, agents and workflows at scale.